**Q: New here. I keep seeing "1M" and "128k" next to Claude Fable 5.2. Does that mean it can write a million tokens in one answer?**

No, the two numbers describe different limits. The 1M figure is the context window: Claude Fable 5.2 has a window of 1M tokens, and that size is the default. The 128k figure is the output limit, meaning the model can generate up to 128k tokens for each request.

So a single reply tops out at 128k tokens, even though the context window is far larger. If you need more generated text than that, it can't come from one request. Claude Mythos 5.2 has identical limits: a 1M token context window by default and up to 128k output tokens per request.